After changing her surname, a paralegal at a state agency signed in to Claude for Government and saw her old name and address still attached to her account. She searched for an edit button and found none.

On the **Account** tab, the **Email** field is the address used to sign in, and like the rest of the tab it is read-only. Claude for Government takes both a person's name and email from the agency's directory. The correction therefore has to come from the team that runs the agency's identity provider or directory, so that team is the one the paralegal should contact. Questions about her organization, role, or seat tier would go to her organization's owner instead.